An investor relations manager is drafting an earnings release for a quarter that included employee share awards, a reorganization and an adjusted profit figure that management likes to quote. He needs to know where each belongs.

The financial-statements skill in Anthropic's finance plugin addresses all three in its income statement presentation considerations. Stock-based compensation (SBC) is classified within the functional expense categories, namely R&D, S&M (sales and marketing) and G&A (general and administrative), with total SBC disclosed in the notes. Restructuring charges are presented separately if material, or included in operating expenses with note disclosure.

The adjusted figure is a non-GAAP measure, which the skill describes as common in earnings releases. If such measures are presented, the skill says to label them clearly and reconcile them to GAAP. It also says qualified financial professionals should review statements before use in reporting or filings.